**Reading a file in `deployments/`**

`deployments/nightly.md` is the kind of file from which `ant apply`, in Anthropic's `ant` CLI 2.18.0 or later, syncs a Managed Agents deployment. Its frontmatter, the YAML block at the top, is the deployment create body. Its Markdown body is the message that starts each run. An agent file under `agents/` looks similar, but there the body serves as the system prompt.

```
deployments/nightly.md   # frontmatter = deployment create body, Markdown body = the message that starts each run
```